**My agent has two needs: catch tool errors before Claude sees them, and have a person approve refunds. Tool runner or hand-rolled loop on the Claude API?**

The refund approval decides it: write a manual loop. Human-in-the-loop approval, custom logging and conditional execution are the cases where a manual loop is recommended over the SDK tool runner (beta), the helper that executes tools and returns results automatically.

Error handling alone would not have justified the switch. The runner lets you inspect a tool result before it goes back, through `generate_tool_call_response()` or `generateToolResponse()`, and stop early or handle the error. It also lets you modify a result, for example by adding `cache_control`. If you keep the runner anyway, gate refunds inside the tool's function and return a "user declined" result.